# The Model Context Protocol in Claude Code

The Model Context Protocol (MCP) is an open source standard for integrating AI applications with tools. Claude Code uses it to connect to hundreds of external tools and data sources. Each connection goes through an MCP server, which gives Claude Code access to your tools, databases, or APIs.

## When a connection is worth making

Repeated copying is the signal. A developer who pastes ticket descriptions from an issue tracker, or numbers from a monitoring dashboard, into the chat is giving Claude a second-hand view of that system. After the matching MCP server is connected, Claude reads the system itself and can act on it.

## What connected servers make possible

With the relevant servers in place, a request to Claude Code can cover several kinds of work:

- **Feature work from an issue tracker.** Claude builds what a JIRA issue such as ENG-4521 describes and creates a PR on GitHub.
- **Monitoring analysis.** Claude checks Sentry and Statsig to see how a feature is being used.
- **Database queries.** Claude finds records in a PostgreSQL database.
- **Design integration.** Claude updates an email template from new Figma designs that were posted in Slack.
- **Workflow automation.** Claude creates Gmail drafts, for example invitations to a feedback session.

## Servers that start the conversation

All of those tasks begin with a request from the user. An MCP server can also work in the other direction by acting as a channel, meaning a server that pushes messages into the Claude Code session. Through a channel, Claude reacts to Telegram messages, Discord chats, or webhook events while the user is away.